**Q: I run a small shop and we've honestly never written up a purchase order. Won't the ap-processor skill in Anthropic's small-business plugin flag every one of my bills as a problem?**

No. The skill's instructions say "Absence of a PO is not an exception." Their reasoning is that many small businesses do not issue purchase orders (POs), so having none is the normal state for a lot of the bills the skill handles. Claude is told to note that the PO is missing and move on. There is one condition: a missing PO is treated as a problem when the owner has said they require POs above a dollar threshold. Without that stated requirement, a bill with no PO is not flagged for that reason.